**What comes back after deleting a user profile on the Claude API**

After a user profile is deleted through the Claude API, the response body contains three fields: `type`, `user_profile_id` and `id`. The first labels the kind of object, and the other two both hold the `uprof_` identifier of the removed profile, with `id` deprecated in favor of `user_profile_id`. This three-field shape is the `DeletedUserProfile` object, the return value of `DELETE /v1/user_profiles/{user_profile_id}`.